Two months after an investigation, an engineer on a coding-assistant product reopens it to prepare a retrospective. Anthropic's request and the team's answer are still in the S3 bucket, but the copies of the flagged prompts and responses are gone.

This follows from the expiry periods of the Case bucket in Enterprise Frontier Safeguards (beta), where Anthropic writes Safety Cases, its requests to investigate a set of messages. On Amazon S3, Safety Case files in `review-cases/`, Safety Notice files in `review-notices/` and your response files in `review-responses/` expire after 2,555 days (about 7 years) by default. Transcripts, the readable copies of each message stored in `transcripts/flagged/`, expire after up to 30 days.

A team that expects to revisit a Transcript later has to copy it to other storage before it expires, for example as a step in the review itself.